**Claude calls `wait` although the result was sent**

If Claude calls the `wait` tool and never reports output that the application already delivered, look at what precedes that output in `messages`. A stored assistant response with zero `content` blocks can lead to this, and the Claude API raises no error about it. Such a response can occur when Claude ends its turn during a running async tool call. The fix is a check in loops that store everything, so that an empty response is left out of the history.